**Someone set up name-based channel rules in Claude Tag before I joined. Where can I see what each one covers, and how do we delete an old one?**

Each channel rule has a row on the **Channels** tab under **Claude's access** at `claude.ai/admin-settings/claude-tag`, and the row opens the rule's page. That page lists the bundles of access the rule attaches, with **Add bundle** available to an Owner. Its **Matching channels** section shows the channels on the **Channels** tab whose names match the pattern.

To delete the rule, an Owner of your Claude organization opens the page's **⋮** menu and chooses **Delete rule**. If the rule chose a self-hosted environment, deleting the rule removes that environment choice too.